At a manufacturing firm, servers reach the internet through a corporate egress proxy named in `HTTPS_PROXY`. A network administrator sets that variable on the machine that forwards requests for self-hosted Claude Code sessions, yet the forwarded requests never arrive at their hosts.

That machine runs the self-hosted Agent Proxy (public beta), and two kinds of its traffic ignore `HTTPS_PROXY`: forwarded session traffic and OAuth 2.0 token requests. Setting the variable doesn't send them through the corporate proxy.

The Agent Proxy's machine needs a direct route to the hosts that those requests go to, and the Anthropic API is one of those hosts. The administrator opens direct routes from the Agent Proxy's machine to each of them. The runners' egress rule, which sets what sessions can reach, should stay limited to the Agent Proxy.